**I've changed careers twice and I usually read up on employers before applying anywhere. My understanding is that the Indeed integration for Claude covers company information as well as job postings. Correct?**

That matches how its Claude marketplace listing describes it. The listing on claude.com says the Indeed integration streamlines the job search process "by bringing Indeed's extensive job database and company information directly into Claude conversations". Two kinds of content are named there: the job database and company information. The listing also names three uses that the integration enables, which are career exploration, job searching and employment research. Both the streamlining claim and those three uses are the listing's own description of the Indeed integration.